Thirty main-loop turns, 15 turns per subagent, 600 seconds per request, 60 seconds for bash, and 8000 characters per tool result are the normal-run bounds on one session that fans work out to parallel subagents. The matching constants are `MAX_MAIN_TURNS`, `MAX_SUBAGENT_TURNS`, `REQUEST_TIMEOUT_SECONDS`, `BASH_TIMEOUT_SECONDS` and `TOOL_RESULT_MAX_CHARS`. Together with `MODEL = "claude-opus-5-6"` and `EFFORT = "xhigh"`, they configure Anthropic's single-file Python orchestration mode example for the Claude API.